**Q: How do I shut off long-term Amazon Bedrock API keys for a whole AWS account, including users that don't exist yet?**

If the account is a member account in AWS Organizations, attach the blocking policy to it as a service control policy (SCP). It then applies to the long-term bearer tokens of every IAM user in the account, and new users are covered too.

The policy holds two Deny statements: one on `bedrock-mantle:CallWithBearerToken` with the key `bedrock-mantle:bearerTokenType`, and one on `bedrock:CallWithBearerToken` with `bedrock:bearerTokenType`. Each sets `Resource` to `*` and uses `StringEquals` against `LONG_TERM`. Coverage of new users matters because the Amazon Bedrock console creates a new IAM user for every long-term token, which a per-user attachment would miss.